Before handing off an action such as publishing an announcement, pushing a change that customers will see, or delivering a legal document to the other party, a useful test is whether a smart, quick colleague would be trusted to do it unsupervised. If not, the final step stays with the person. Under that division of labor, Claude handles the preparation in Claude Cowork and the user does the sending, posting or pushing.